**Review: a teammate's cost-saving setup for Claude Code**

The proposed change adds two environment variables and moves the team's procedures into CLAUDE.md:

```text
MAX_THINKING_TOKENS=8000
CLAUDE_CODE_GOAL_CHECKIN_MINUTES=0
```

**`MAX_THINKING_TOKENS=8000`: confirm the model first.** This variable lowers the extended thinking budget on models with a fixed thinking budget. If the team uses an adaptive-reasoning model, a nonzero value is ignored and nothing is saved. In that case, lower the effort level instead.

**`CLAUDE_CODE_GOAL_CHECKIN_MINUTES=0`: correct for its purpose.** Goal check-ins happen when background work leaves an active goal waiting and Claude Code prompts Claude to look at that work. Each idle check-in is a new turn over the full context, capped at three per goal between user prompts. A value of `0` switches them off.

**CLAUDE.md grew to 450 lines: please change.** The added material is a database migration procedure and a PR review checklist. Because Claude Code loads CLAUDE.md into context at session start, those tokens are present even when someone is fixing an unrelated bug. Move both into skills, which load on demand only when invoked, and aim for fewer than 200 lines of essentials in CLAUDE.md.

**Missing: cross-session messages.** The change description says several of us keep multiple sessions open. When one session sends a message to another that is idle, Claude Code delivers it as a new turn, and Claude reads the receiving session's full context each time. Setting `crossSessionInbound` to `hold` holds inbound messages rather than delivering them.